A developmental biologist has one dataset with both RNA and ATAC counts and another with spliced and unspliced layers. She copies the setup pattern that worked for scVI and wonders what must change. Under the scvi-tools 1.x API, the environment reference in the scvi-tools skill of Anthropic's Bio-Research plugin shows that two models depart from that pattern.

MultiVI uses MuData, so its method is `setup_mudata` and it takes `mdata`, with one layer argument for RNA and one for ATAC:

```python
scvi.model.MULTIVI.setup_mudata(mdata, rna_layer="counts", atac_layer="counts")
```

The veloVI model keeps the method name `setup_anndata`, but its class lives in `scvi.external` instead of `scvi.model`:

```python
scvi.external.VELOVI.setup_anndata(adata, spliced_layer="spliced", unspliced_layer="unspliced")
```

Each also has a package requirement in the reference: MultiVI needs mudata 0.2.0 at minimum, and veloVI needs scvelo 0.2.5 at minimum.